**multi-agent-swarm and ralph-loop both keep a .local.md file. They store basically the same thing, right?**

No. They share the `.claude/plugin-name.local.md` format, YAML frontmatter followed by a markdown body, but the comparison in the plugin-dev toolkit's plugin-settings reference shows that these two Claude Code plugins fill it differently.

The multi-agent-swarm plugin uses `.claude/multi-agent-swarm.local.md` for agent coordination state. Its frontmatter holds agent metadata, such as `agent_name` and `coordinator_session`, and its body holds the task assignment.

The ralph-loop plugin uses `.claude/ralph-loop.local.md` for loop iteration state. Its frontmatter holds loop configuration, such as `iteration` and `max_iterations`, and its body holds the prompt to loop.